**Q: I'm new to all this and I have a handful of templates saved in my Canva Pro account. How does Claude decide which one my posts get?**

Under the canva-creator skill in Anthropic's Small Business plugin, the choice is yours. For Canva Pro and Teams users, the skill instructs Claude not to auto-select a brand template. Claude is to list the candidate templates it found in your Canva library and ask which to use. The skill's sample message includes last-edited dates:

```
I found 3 templates in your Canva library that could work for feed posts:
1. Square Post - Blue  (last edited March 2026)
2. Summer Promo - Green  (last edited April 2026)
3. Product Feature Card  (last edited Jan 2026)

Which one should I use?
```

The skill's stated reason is that these plans lack brand-template API access, and a wrong guess produces designs in the wrong colors and fonts.